**How a Safety Case closes after a response file**

Enterprise Frontier Safeguards, a beta offering from Anthropic, uses Safety Cases to ask your team to investigate a set of messages. Anthropic writes each Safety Case as a JSON file under `review-cases/` in your Case bucket, the customer-owned storage that you select for Safety Cases and Transcripts. One way to answer is a response file, which reports what your team found. On Amazon S3 it goes to `review-responses/<case_id>.json`.

Writing that file does not close the case immediately. Anthropic looks at `review-responses/` on a schedule, so a gap between your write and its read is normal, and you should allow a day.

The gap does not eat into your deadline. You have 7 calendar days to respond to a Safety Case, and what matters is when you wrote a valid file. If the write falls inside the 7 days, the response counts even when Anthropic reads it after the window has ended.

Once Anthropic reads a valid response, it rewrites the Safety Case file and sets `status.type` to `closed`. The result therefore appears in the file that first described the case, under `review-cases/`. The same file carries `status.reason`. When `status.reason.type` is `responded`, you have confirmation that Anthropic received what your team sent.

Closing is final. A Safety Case that has closed never reopens, and any response file written for it after that point is ignored.